**Q: Haiku 5.5, effort changes between turns, must run on AWS. Options?**

Use Claude Platform on AWS. Claude Haiku 5.5 supports per-message effort (beta `mid-conversation-output-config-2026-07-01`, a `system` message that sets a new level) there, but neither Amazon Bedrock nor Amazon Bedrock (`bedrock-runtime`) lists it.

Claude Opus 5 and Claude Sonnet 5.5 follow the same pattern. All three work on the Claude API, Google Cloud (Anthropic managed and Google managed), Microsoft Foundry under either hosting, and Claude Platform on AWS. On Amazon Bedrock, Claude Opus 5 answers the change with a 400 error, `Extra inputs are not permitted`.

Check your `thinking` setting as well. Claude Opus 5 and Claude Haiku 5.5 reject the change with `thinking: {"type": "disabled"}`, and Claude Sonnet 5.5 rejects it with `thinking: {"type": "between_tools"}`. Omit `thinking` or send `thinking: {"type": "adaptive"}`.